**Q: I run platform infrastructure, and I'd expect Box to have stood up a dedicated pipeline for document generation. Did it?**

It didn't. Box's principle for integrating Anthropic's Skills API was to change as little as possible. Box already routes all LLM (large language model) requests through a production gateway that handles logging, request counting and access control, and document generation runs through that same gateway. The team added exactly two data paths: file upload on the way in and file download on the way out. In Anthropic's Box case study, Darryl Sladden, Staff Product Manager for AI at Box, said the rest was unchanged: "Everything else: the same file versioning, the same ownership. The only difference we have to talk about is those two paths."